Devon, a solutions engineer, has a demo in which an agent chooses two customer stories for a pitch from a tiny sample folder. The real library holds hundreds of files, and he wonders whether the writing agent should open them all itself once the demo goes live.

The Claude Cookbook multiagent sales-proposal example, built on the Claude Managed Agents beta, deals with the same gap. Its case-study picker reads seven files, but in production it would read hundreds. The picker is a subagent, meaning a separate agent with its own context that a coordinator agent delegates to. The library's volume therefore never enters the coordinator's context.

Devon can copy the arrangement. He mounts the stories under `/mnt/user-data/case_studies/`, creates a picker that can only read the local library, and has the coordinator send it the prospect's industry, size and priorities. The picker selects the two best matches, and the coordinator writes the pitch.